To make Claude's built-in GitHub tools (the `mcp__github__` tools) fail on self-hosted Claude Code runners, apart from calls that begin or end watching a pull request, leave Anthropic-managed git off and don't register the runners directly with Anthropic. Apply this to all runners in the environment. Keeping them registered through the self-hosted Agent Proxy, which is in public beta, without the claude.ai-provided git access is how you narrow the GitHub access that sessions retain through Anthropic.